**Telling full from partial MCP event delivery**

To learn whether an MCP (Model Context Protocol) client can receive events by poll, by push and by webhook, or only by some of these, look at how its cell is filled in the Events column of the MCP Extension Support Matrix. Named modes are a complete list of what that client supports: OpenCode's "Push" means push alone, and Kody's "Poll, webhook" leaves out push. Only a check mark signals that all three delivery modes of the MCP Events extension are available.